"What if we pick an older model?" suggests a developer at a vintage bicycle parts shop. His agent coordinates many other agents to match photos' captions against part numbers, and he assumes that swapping `claude-opus-5-6` for `claude-opus-4-6` would put the job on a finished, non-beta version of the capability.

The swap would not do that. The capability is dynamic workflows in Claude Managed Agents, which lets an agent write a workflow (a program that runs many agents and combines their results) and start runs of it. It is in beta on every model, including both of those. Changing platform makes no difference either: the status is beta on the Claude API, on Claude Platform on AWS, and on Claude Models on Google Cloud (Anthropic managed).

He can choose the model on other grounds, and he sends the beta header `managed-agents-2026-04-01` in every case.